**Design note: who can read payloads in an MCP tunnel**

MCP tunnels on Claude Platform (research preview) carry requests from Anthropic's back end to MCP servers in a private network, and the path crosses a third party's network. cloudflared, the connector you run, dials out to the *tunnel edge*: Cloudflare edge servers in `198.41.192.0/19` and `2606:4700:a0::/44`, on port 7844 over TCP and UDP. Cloudflare operates that underlying network, while Anthropic provisions and controls the tunnel on top of it.

Payload confidentiality across this path comes from *inner TLS*. This is a second TLS handshake, carried inside the tunnel's plaintext WebSocket stream. Its endpoints are Anthropic's back end and the proxy, the Anthropic routing component that you run in your network. During the handshake the proxy presents a server certificate signed by a certificate authority (CA) that you registered on the tunnel. You alone hold the private key, so the transport provider can read neither request payloads nor response payloads.

The result for each hop is as follows:

| Component | What it sees of an MCP request |
| --- | --- |
| Tunnel edge | Ciphertext |
| cloudflared | Ciphertext |
| Proxy | Readable payload, since inner TLS terminates here |

cloudflared runs inside your network, yet it still handles only ciphertext. The proxy is the first point on your side where a request can be read.

The stack's two runtime credentials therefore do different jobs. The tunnel token authenticates cloudflared's outbound connection to the edge. The CA-signed server certificate is what the proxy uses for inner TLS. Both can be supplied through programmatic access, where a setup component provisions them, or manually.